A sales director at a software company knows exactly what she wants from advertising: more product demos booked, at a cost she can defend. She does not know her way around ad platform dashboards and would rather state the goal in a sentence.

Adspirer Search Ads, a paid search plugin on the Claude marketplace, is built around that way of working. Its listing says, "Create campaigns through conversation, not dashboards." The example objective it gives is "more demos under a $50 cost-per-lead," where cost-per-lead is the ad spend for each prospective customer gained. According to the listing, Adspirer turns an objective like that into well-structured search campaigns and then keeps working after launch. So the director describes the outcome and the cost ceiling in conversation, and the campaigns for Google Ads or Microsoft Advertising are built from that objective.